**Is `/checkup` different from `/doctor`?**

*I see both in Claude Code. Which one should I run, and can either help with our bloated CLAUDE.md?*

They are the same command, because `/checkup` is an alias of `/doctor`. The alias arrived in Claude Code 2.1.205 (July 8, 2026), the release that turned `/doctor` into a full setup checkup able to both diagnose issues and fix them. For your oversized file, you want the check added a day later in 2.1.206 (July 9, 2026): it proposes trimming checked-in `CLAUDE.md` files by cutting content that Claude could derive from the codebase. On 2.1.206 or later, type either `/doctor` or `/checkup` to get it.